# Code Review: A `github_repository` Resource in Claude Managed Agents

A pull request adds a session for Claude Managed Agents (beta) using the Python SDK. A `github_repository` resource clones a repository into the session's container when the session starts. The submitted resource reads:

```python
{
    "type": "github_repository",
    "url": "https://github.com/anthropics/claude-cookbooks.git",
    "authorization_token": GH_TOKEN,
}
```

**Comment 1, required change: the URL.** The `url` field takes the plain `https://github.com/{owner}/{repo}` form. The `.git` suffix has to go, and an SSH address is not a valid substitute.

**Comment 2, suggestion: pin the ref.** The `checkout` field pins a branch or a commit. For this job, `{"type": "branch", "name": "main"}` states exactly which branch the agent works on.

**Comment 3, question answered: the mount location.** The author asked where the files land. The default is `/workspace/<repo-name>`, which here means `/workspace/claude-cookbooks`. Setting `mount_path` overrides that default, and this session has no reason to change it.

The revised call, where `client` is an `anthropic.Anthropic()` instance, `reviewer` is an existing agent, `env` is an existing environment and `GH_TOKEN` holds a GitHub token:

```python
session = client.beta.sessions.create(
    agent=reviewer.id,
    environment_id=env.id,
    title="Cookbook audit",
    resources=[
        {
            "type": "github_repository",
            "url": "https://github.com/anthropics/claude-cookbooks",
            "authorization_token": GH_TOKEN,
            "checkout": {"type": "branch", "name": "main"},
        }
    ],
    betas=["managed-agents-2026-04-01"],
)
```

**Comment 4, check before merging.** Confirm that `env` was created with type `anthropic_cloud`. Self-hosted sandboxes do not clone GitHub repositories, so the repository's skills are discovered only in an Anthropic-hosted environment.